A newly hired operations analyst at a machine shop asks why she can't just pull one report showing production, quality and repairs for the same part. The reason is the premise of `join-keys.md`, a reference file in the `data-consolidate` skill of the Claude for Manufacturing plugin, kept in Anthropic's `anthropics/claude-plugins-official` repository. A plant, the file says, does not have one database. It has five to eight systems, bought at different times by different departments, and the same physical thing carries a different identifier in each one. Records therefore have to be matched across systems whose identifiers disagree. The file's opening instruction to Claude is short: "Load this before joining anything." It then lays out the join keys and the rules for making identifiers comparable.